Caching an MCP server's list results requires two things: content that does not shift with the session, and a way to learn that a cached copy has gone stale. Staleness is handled through a TTL (time to live) that the server advertises on list responses and its interaction with `notifications/*/list_changed`, the subject of SEP-2549. Stability comes from eliminating sessions from the Model Context Protocol, which is the work of SEP-2567, created 2026-03-11.